A fantasy-sports analysis app reconstructs which helper agents exist by replaying a session's whole event history after every server restart. The developer also wants to look up one helper and retire the ones that are done.

Claude Managed Agents (beta) has endpoints for all three needs. In a multiagent session each agent runs in its own thread, and threads can be listed, retrieved and archived:

- List: `GET /v1/sessions/{sid}/threads`
- Retrieve: `GET /v1/sessions/{sid}/threads/{tid}`
- Archive: `POST /v1/sessions/{sid}/threads/{tid}/archive`

The Python SDK sets the `managed-agents-2026-04-01` beta header automatically:

```python
threads = client.beta.sessions.threads.list(session_id)
thread = client.beta.sessions.threads.retrieve(thread_id, session_id=session_id)
client.beta.sessions.threads.archive(thread_id, session_id=session_id)
```

Listing takes only the session id, while retrieving and archiving take the thread id first and the session id as a keyword. The list includes the primary thread, the coordinator's own, alongside the helpers.